**Q: I chose Notion as my document format in the Small Business plugin. Am I right that it won't write over pages I already have?**

Yes. Under the `notion` preference in Anthropic's Small Business plugin, the document is created as a page through the Notion connector, in a destination that the owner names, and an existing page is never overwritten. The write rules are the same ones that `shared/artifact-style.md` sets for the `notion` preference.

The plugin's `document-format.md` file also covers a missing connection. If Notion is not connected for that run, it tells Claude to say so and fall back to the HTML artifact, the plugin's default styled page, rather than block the deliverable.